`stdout` and `stdin` are reserved for protocol traffic in the Model Context Protocol (MCP) stdio transport, where the client runs the server as a subprocess. Specification version 2026-07-28 sets a rule for each side. The server MUST NOT write anything to its `stdout` that is not a valid MCP message, and the client MUST NOT write anything to the server's `stdin` that is not a valid MCP message.